**Deciding whether an authorization server qualifies for grants**

Two conditions rule an authorization server out: being unable to perform one of the required checks, and serving several tenants, whether the authorization server or the MCP server does so. Either one means refusing grants and having the operator ask their Anthropic account team first (Keycloak with its setup guide is the sole exception for missing checks). A qualifying server runs all checks per request, since users of a self-hosted Claude Managed Agents deployment create agents and pick the MCP server, scope, and tenant (`aud_tenant`) behind its workload authorization grants.